**Two behaviors that are configured with objects**

Claude's conduct while a Slack guest is in a channel, and the way Claude takes part in a channel, are each described with an object in the Claude Tag API, a beta for Claude Enterprise organizations only. The first uses a guest policy object in `guest_policy`, spelled `GuestPolicy` in C# and Go and `guestPolicy` in Java and PHP. The second uses a reply mode object in `reply_mode`, spelled `ReplyMode` in C# and Go and `replyMode` in Java and PHP.